**Reaching features ahead of the standard API**

New model capabilities and experimental features on Claude Platform can be used before they become part of the standard API, provided the request unlocks them. Summarizing a conversation while it keeps going (background compaction on the Messages API, available on select models) is at that stage, and it is unlocked by `compact-2026-09-04`. An identifier of this kind, which opens access to not-yet-standard functionality, is called a beta header.